**Commercial or consumer: which privacy description applies**

A person on Claude Free, Pro or Max is using a consumer product, and that remains so when an account on one of those plans uses Claude Code; Anthropic addresses these products separately. Customers of commercial products such as Claude for Work and the Anthropic API are the audience for the Anthropic Privacy Center's description of personal data processed by computer use, the beta feature in which Claude works from screenshots to click and type on a computer.